**Getting a 400 when I group Claude cost by `claude_project_id` from my Console organization. Why?**

Project breakdowns aren't open to Claude Console organizations. In the Usage and Cost Analytics API (beta), grouping or filtering by `claude_project_id` or by project tags returns a `400` error unless the caller is a Claude Enterprise organization with access to project tags. These dimensions refer to claude.ai projects and their tags, and being on Claude Enterprise doesn't avoid the error without that access.

The rules for project tags also apply when you include chat and session tags. If you call with a parent organization's key, separate rules apply to it. For a Console organization, you can break down cost by `workspace_id` or `api_key_id` instead.